Reporting Claude spend per cost code is incomplete if it counts only work done in projects. From December 16, 2026, usage and cost could be split by a tag across projects and also across the chats and sessions outside them. This was a beta capability, limited to eligible Claude Enterprise organizations, and it was part of the Usage and Cost Analytics API.